**Review my `routes` block?**

*Tunnel proxy newbie. I wrote dash-prefixed entries, each with a name and a URL like `https://search.internal`. Look right?*

Two things need fixing. First, `routes` in the MCP tunnel proxy (MCP tunnels on Claude Platform, research preview) is a flat `map[string]string`, not a list: each key is a subdomain or full hostname, and each value is one upstream URL string. Second, the value must be exactly `scheme://host:port`, and the port is mandatory, so `https://search.internal` is incomplete.

```yaml
routes:
  search: https://search.internal:443
  wiki: http://10.0.0.12:8080
```

Bare keys like `search` require `tunnel_domain` to be set. An `https://` upstream also needs `upstream.tls.ca_file` or `upstream.tls.include_system_cas`.